Low-input samples normally show a high level of duplicates in nf-core ATAC-seq runs, and removing them is the pipeline's default behavior. Deeper sequencing is the one further option suggested for consideration. This assessment is given under the ATAC-seq problems in the troubleshooting reference of the nextflow-development skill, which is part of Anthropic's bio-research plugin.